Asking Claude Opus 5.6 an arithmetic question from Java and seeing summarized thinking beside the answer takes three imports and one builder chain. The chain sets the model id, a token limit, an adaptive thinking config whose display is `SUMMARIZED`, and the question. The imports share the package `com.anthropic.models.messages`: `ThinkingConfigAdaptive` for the thinking mode, `ContentBlock` for the response items, and `MessageCreateParams` for the Claude API request itself.

```java
import com.anthropic.models.messages.ContentBlock;
import com.anthropic.models.messages.MessageCreateParams;
import com.anthropic.models.messages.ThinkingConfigAdaptive;

MessageCreateParams params = MessageCreateParams.builder()
    .model("claude-opus-5-6")
    .maxTokens(16000L)
    .thinking(ThinkingConfigAdaptive.builder().display(ThinkingConfigAdaptive.Display.SUMMARIZED).build())
    .addUserMessage("What is 27 * 453?")
    .build();

for (ContentBlock block : client.messages().create(params).content()) {
    block.thinking().ifPresent(t -> System.out.println("[thinking] " + t.thinking()));
    block.text().ifPresent(t -> System.out.println(t.text()));
}
```